A billing specialist needs to know which of his company's materials deserve the most trust when a customer disputes how a refund policy works. He has a policy document, a teammate's email and a forum post in front of him.

In the customer-research skill of Anthropic's customer-support plugin, Claude searches five tiers of sources, and Tier 1, official internal sources, carries the highest confidence. Three places make up this tier. The knowledge base, if one is connected, holds product docs, runbooks, FAQs and policy documents. Cloud storage holds internal documents, specs, guides and past research. The internal-facing product roadmap holds feature timelines and priorities. His policy document therefore belongs to Tier 1, while the email and the forum post fall in lower tiers. The skill's note on Tier 1 is to trust it unless clearly outdated and to check dates.